**Q: I'm writing onboarding notes for a team on Ubuntu, WSL and macOS. What are all the ways to install Anthropic's `ant` CLI?**

There are three routes. The install script covers your whole team, since it supports Linux, WSL and macOS and needs no sudo. Homebrew is an option for the macOS users. Building from source with Go is the third, and it requires Go 1.26.11+.

```sh
# Linux, WSL and macOS
curl -fsSL https://platform.claude.com/install/ant.sh | sh

# macOS with Homebrew
brew install anthropics/tap/ant

# From source (Go 1.26.11+)
go install github.com/anthropics/anthropic-cli/v2/cmd/ant@latest
```

For a single instruction that works on all three systems, put the script line in your notes. It installs the latest release of `ant`, the command-line tool for the Claude API.